Every 15 seconds, with the check made after each tool call, a running session in the claude-quickstarts docker-memory demo brings its mounted memory folder and the server-side memory store back into agreement. One further pass happens at a clean end of the session. The component doing this is `EnvironmentWorker` from the Python SDK, and a developer who wants a different cadence adjusts it through `memory_sync_interval` on that class.